**Manual, Auto-accept or Auto: choosing in Claude Code**

Manual, Auto-accept and Auto are Claude Code permission modes, and none of them is the right or wrong choice. Manual asks before each file edit or command. Auto-accept approves file edits and common filesystem commands but asks about other commands. Auto drops routine prompts and relies on a background safety check that screens most actions. Pick whichever amount of oversight you are comfortable with.